Olu leads an accounting-software team whose rule is that work on the ledger code gets tested before it is called done. He is tired of repeating this in chat each time Claude opens those files.

In Claude Code, a `PostToolBatch` hook can deliver the reminder. The event runs once after every tool call in a batch has resolved, and the hook may return `additionalContext`, a string that is injected one time before the next model call. Olu's script looks through the batch's `tool_calls` input for ledger paths and, when it finds them, returns:

```json
{
  "hookSpecificOutput": {
    "hookEventName": "PostToolBatch",
    "additionalContext": "These files are part of the ledger module. Run pytest before marking the task complete."
  }
}
```

However many ledger files were read in parallel, the batch produces one injection. The hook can also use the JSON output fields available to all hooks.